Priya runs an internal ticketing service and wants each request from Claude labeled by agent. Her first attempt splits a long identifier on slashes and counts positions.

That identifier is the `sub` claim of the identity token, a signed JWT that Claude Tag presents to systems connected through Federated agent access. Its form is `wimse://identity.anthropic.com/org/<organization ID>/agent/<agent ID>`, for example (made-up IDs):

```
wimse://identity.anthropic.com/org/org_01Hx7rQkPzT9sN3mVbJw2eYd/agent/cagt_01Mz4kVnXr8TqWb2pLsJ7hYe
```

Priya can skip the parsing. The `tenant` claim repeats the `org/` segment, and `agent_id` repeats the `agent/` segment. A gateway or authorization server can read every claim, so it can use those two instead of `sub`. An AWS trust policy matches on `sub` and `aud` only, and a Google Cloud attribute condition can read `sub` or `tenant`. The `tenant` value is the Claude organization ID, not a cloud or identity provider's tenant ID.